Ruby applications that read a default version constant from the Vertex or Bedrock client class will not find it after upgrading the Claude API Ruby SDK to the release that uses API version `2026-10-21`. The removal covers both classes, so a project that uses only one of them is still affected if it references the constant. The full names to search for are `Anthropic::VertexClient::DEFAULT_VERSION` and `Anthropic::BedrockClient::DEFAULT_VERSION`.